Mei is checking a rewritten invoicing program and learns that, for a few inputs, the new output differs from the old. Some of the changes look harmless to her. She asks whether the software can wave them through itself.

In the code-modernization plugin for Claude Code it cannot. The plugin's proof checks whether new code behaves like the old, and the changelog for version 1.0.0 sets the rule: "A difference the proof finds is accepted once per input by a person, never by the tool." The changelog files this among the things that only people can decide. In practice, Mei looks at each input that produced a difference and decides whether to accept it. Acceptance happens once for each input, and the result lists the approvals.